Tropic, listed among the plugins in the Claude marketplace, describes itself as a way to check software and AI prices. Its listing says that once Tropic is connected to Claude, a user can benchmark their pricing against "$18B+ in verified technology transactions", meaning more than $18 billion. The figure and the word "verified" are claims made in Tropic's own listing.